Some assistant messages in a local session transcript were sent in by the client as conversation history and were not produced by Claude during that session. The Compliance API's Retrieve local session messages endpoint returns what the model received, without verifying who authored it, and sets `provenance.type` to `client_asserted`. The label appears only on assistant content, never on user-role messages. Seeing it does not establish that a client modified anything, because ordinary request or client processing can also cause it.